**Where Claude Tag attaches a connector's credential**

When Claude makes an API call from a Slack channel using a Claude Tag connector, the credential is added at the network boundary, outside the isolated sandbox where Claude does its channel work. If the call targets a host that hasn't been allowed, it never goes out, because it gets blocked instead of sent. The component that adds the credential at that boundary is called Agent Proxy.